Noor edited her accounting firm's add-in file so that Claude cannot delete email. Several partners installed Claude from the store months ago, and an earlier copy of her file is already deployed. She needs the change to reach everyone.

To deploy a Claude for Outlook manifest that has `mail.delete` in `disabled_features`, Noor first raises the number in its `<Version>` element, because she deployed this manifest before. She then uploads the file in the Microsoft 365 Admin Center.

The setting applies only to the add-in installed from that file, so the partners' store copies are not covered. She removes any deployment from the store and turns off store installs for her users. After the update reaches Outlook, she asks Claude to delete a test email, and Claude replies that an administrator has turned off deleting.